The "Privacy-focused in-house team (US + EU)" starter pack is one of three suggested sets of sources in the reg-feed-watcher source catalog of Anthropic's claude-for-legal regulatory-legal plugin. It consists of the Federal Register with FTC and HHS/OCR agency filters, FTC RSS, CFPB, the California AG, CPPA by email, the New York AG by page watch, EDPB, ICO, CNIL, DPC Ireland by page watch, IAPP and the Future of Privacy Forum (FPF).